**Q: Our Claude Enterprise org still has the older Chat and Chat + Claude Code seats. When SCIM adds someone, which seat do they land on?**

They get the highest seat type that is available at the moment they're added. On a legacy Enterprise plan with those two seat types, a user provisioned through JIT or SCIM is placed on Chat + Claude Code if one of those seats is available. A Chat seat covers Claude on the web, desktop, and mobile apps, and Chat + Claude Code adds Claude Code access on top.

The automatic assignment isn't permanent. Anyone with the Admin role or above can open **Organization settings > Members** afterward and change the person's seat type by hand.